**Q: New to Claude Managed Agents. When I read a figure like "$0.47 a chart," is the cloud environment the agent works in part of that price?**

No. Anthropic's costs for Chartography, Surge AI's 100-question chart-reading benchmark, leave out sandbox time. The sandbox is the cloud environment that Claude Managed Agents provides, and these runs used the standard cloud sandbox. The omission is small: sandbox time added under 1% to the cost of the August 2026 runs. For the $0.47 USD figure, which came from a Claude Opus 5 executor with a Claude Fable 5.1 advisor, that is less than half a cent per chart. The under-1% share was measured on those chart-reading runs only.